**Spot tools in the CoinDesk Data & Indices Connector**

The CoinDesk Data & Indices Connector for Claude, a provider of real-time and historical digital asset market data, includes six tools for spot markets. Each tool name begins with the prefix `fetch_spot_`, followed by a suffix: instruments, tick, ohlcv, orderbook, trades or toplist. The Claude marketplace listing gives them in this order:

```
fetch_spot_instruments
fetch_spot_tick
fetch_spot_ohlcv
fetch_spot_orderbook
fetch_spot_trades
fetch_spot_toplist
```